**Shutdown requests in Claude Code agent teams**

A shutdown request is what the team lead, the main session, sends to a teammate to end its session gracefully. You prompt it by referring to the teammate by name. For a teammate named researcher:

```text
Ask the researcher teammate to shut down
```

The teammate has two possible responses. It can approve and exit gracefully, or it can reject the request with an explanation. Agent teams are an experimental Claude Code feature, enabled with `CLAUDE_CODE_EXPERIMENTAL_AGENT_TEAMS=1`, and have known limitations around shutdown behavior.